**Q: A few folds in, my main agent's tool list is getting long. Is there a point where the single-agent-loop-kit says to do something about it?**

A: Yes, at roughly 30 to 50 tool definitions. Each fold in Anthropic's single-agent-loop-kit turns a subagent's API calls into tools that the main agent calls directly, and the kit checks the count while wiring those tools in. If the main agent now carries more than about 30 to 50 tool definitions, the kit advises deferring the less common ones behind tool search, so that they are loaded on demand. The advice covers only the less common tools, and the kit gives the threshold as an approximate range, not an exact number.